Sorting mapped Security posture events by severity will not surface the urgent ones. Priority is a property you give to an alert, and you set it in the detection rule responsible for raising that alert. The events themselves, converted from Anthropic Compliance API activities to Open Cybersecurity Schema Framework (OCSF) 1.6.0, are all marked Informational, which means `severity_id` is `1` on each of them.